**Decision guide: which SonarQube instance does the plugin need?**

The SonarQube plugin, published by SonarSource in the Claude plugin marketplace, is meant to enforce SonarQube code quality and security automatically while an agent codes. SonarSource says it takes the standards already applied to developer-written code and applies them to every line Claude produces, with 7,500+ rules, secrets scanning, agentic analysis and quality gates across 40+ languages. Two questions determine whether a team meets the prerequisites.

**Does the team have a SonarQube instance?**
If not, it needs one first, because the plugin requires it. Three kinds are accepted: SonarQube Server, SonarQube Cloud and SonarQube Community Build.

**Does the team want code verified after every edit?**
That behavior comes from Agentic Analysis. When it is enabled, the plugin's PostToolUse hooks, which are hooks that run after a tool call, start a SonarQube analysis each time a file is edited. Nobody has to invoke it, and a problem surfaces at the moment it enters the code instead of waiting for a CI pipeline or a pull request. Agentic Analysis has two conditions: the instance must be SonarQube Cloud, and those features must be enabled in the organization's admin settings.

**Outcomes**

- A team on SonarQube Server or Community Build meets the plugin's basic prerequisite but not the one for Agentic Analysis.
- A team on SonarQube Cloud without the features enabled also meets the basic prerequisite, and must have them turned on in the admin settings to use Agentic Analysis.
- A team on SonarQube Cloud with the features enabled meets both requirements.